Installing the Claude Desktop `.msix` on a Claude for Government fleet depends on Windows permitting trusted app packages that come from somewhere other than the Microsoft Store. Administrators do not need to turn on Developer Mode for this. Where a security baseline manages the relevant policy, they enable it: its display name is **Allow all trusted apps to install**, and its identifier is `ApplicationManagement/AllowAllTrustedApps`.